**The `scroll` browser action**

`scroll` is the Claude Messages API browser toolset action that scrolls at a viewport position. Its input, `BrowserScrollInput`, takes a `scroll_direction` with four possible values: `"up"`, `"down"`, `"left"` and `"right"`. It also takes a `target`, which must be a coordinate target. That type, `BrowserCoordinateTarget`, gives a point in viewport pixels, with `x` measured from the left edge and `y` from the top edge. An example input:

```json
{
  "scroll_direction": "down",
  "target": { "type": "coordinate", "x": 400, "y": 300 }
}
```